Three jobs define the Compliance API for the security, legal, and compliance teams that use it. They audit activity, they send events onward to downstream tooling, and they retrieve or delete content. The content side has a boundary. The content endpoints, which handle chats, files, projects, project attachments, and sessions, serve Claude Enterprise data only, and they require a Compliance Access Key that carries the relevant scope.